`libvideosdk.so` is the main library of the Zoom Video SDK for Linux, and running an app built on it requires a versioned symlink named `libvideosdk.so.1` that points to it. The Linux guide in the partner-built Zoom plugin lists this among the required symlinks for runtime setup. The link is made inside the `lib/zoom_video_sdk` directory:

```bash
cd lib/zoom_video_sdk
ln -sf libvideosdk.so libvideosdk.so.1
```